A school district's technology coordinator, an Owner on its Claude Enterprise plan, has fixed a typo in a lesson-planning plugin that she uploaded last month as a ZIP file. Her plan is to delete the existing entry, then upload the corrected file, and she is saving a backup copy in case the fix breaks something. The deletion step is unnecessary. In a manual marketplace (a Team or Enterprise organization marketplace filled by uploading ZIP files), a plugin uploaded with the same name as an existing one is saved as a new version, and earlier versions aren't deleted. She keeps the plugin's name unchanged, clicks "Add," selects "Upload a plugin," chooses "Add to an existing marketplace," and uploads the corrected .zip, which must be under 200 MB.